Nineteen specialized fix skills, aimed at specific rule categories of the UI5 linter, are available for modernizing SAPUI5 and OpenUI5 apps. The linter serves every one of them twice, for detection and for verification. Examples include `/fix-js-globals`, `/fix-cyclic-deps` and `/fix-manifest-json`. All 19 ship in the UI5 Modernization plugin, which is listed in the claude.com plugin marketplace.